A nurse already has Claude linked to a few tools she uses for work. On her days off she hikes, orders groceries and listens to audiobooks, and she wonders whether Claude can reach those apps too or whether it stops at the office.

Anthropic answered this on April 23, 2026, when it announced that it was expanding connectors in the Claude apps. A connector links a service to Claude and gives Claude access to it on the user's behalf. Alongside the work tools people already used, the announcement added apps used throughout the week, including AllTrails, Instacart, Audible, Tripadvisor and Intuit TurboTax. The nurse can install the ones she wants with a click on desktop or a few taps on mobile, and each connected service is then available in every conversation she has with Claude.